A paralegal comparing old board records from two employers sees that the formal decisions open with slightly different words. She assumes the phrases mean the same thing and that any of them will do in a new draft.

The board-minutes skill in the corporate-legal plugin of Anthropic's claude-for-legal repository takes the opposite view. It says of resolution wording: "The language is house style, not interchangeable." Claude is told to use the exact resolution language from the seed minutes, the company's own minutes that serve as the template.

The skill gives three variants as examples: "RESOLVED, THAT," "BE IT RESOLVED" and "RESOLVED" alone. If her current company's seed minutes open each resolution with "BE IT RESOLVED," the resolutions in the new draft are to open with those words, and her previous employer's phrasing has no place in them.